**Review questions: Linked billing in Claude Platform OAuth**

Linked billing lets an app bill Claude API requests to a customer's Claude organization. Claude Platform OAuth is a Beta Service that can change and might not be suitable for production use.

**1. A customer leaves their own API key for Linked billing. Whose rate limits govern their traffic?**
Yours. The requests run in your organization, so your rate limits and data terms apply. The customer's zero data retention, business associate agreement (BAA), customer-managed encryption keys (CMEK) and IP allowlist don't.

**2. That customer's nightly job uses Message Batches. Who pays after the move?**
You do, because batches can't bill a customer. Claude Managed Agents and billable code execution work the same way. An organization that Anthropic has limited to billing customers can't use any of the three.

**3. A job checks every customer's link status once a day. What changes if it runs hourly?**
An unlink shows up sooner, and you send more requests. Either schedule serves the same purpose, which is keeping your product's view of linked customers up to date.

**4. `POST /v1/user_profiles/{id}/unlink` returned `503` three days ago. Today the same call returns `200` with `revoked_connection_ids` empty. Is the customer fully unlinked?**
You can't conclude that. More than a day after the failure, a repeat can return exactly this response without revoking what's left of the connections that the failed request ended. Those connections can still hold OAuth tokens or billing access. Send a revocation request to `auth.claude.com` for each `connection_id` that you stored before the failure.